**Q: My deposition outline from the litigation-legal plugin has bracketed tags after every citation. What do they mean, and can Claude clean them out?**

They show where each authority came from, and Claude is told never to strip or collapse them. The deposition-prep skill in Anthropic's claude-for-legal repository requires a tag on every rule reference, case cite and authority:

- `[Westlaw]`, `[CourtListener]`, `[Trellis]`, `[Descrybe]` or the MCP tool name: retrieved from a legal research connector.
- `[web search — verify]`: found by web search.
- `[model knowledge — verify]`: recalled from training data.
- `[user provided]`: supplied by the partner or senior associate.

Document citations by Bates or production number keep their native source. Anything tagged `verify` carries higher fabrication risk and should be checked before the deposition.